A team of five passes around shell aliases stuffed with `--append-system-prompt` text. One alias gives Claude Code a patient-tutor voice, another a terse-reviewer voice, and all of them repeat the project's naming rules. The copies have drifted apart from laptop to laptop.

System prompt flags such as `--append-system-prompt` suit per-invocation instructions, and Claude Code has better homes for both of this team's lasting needs.

The tutor and reviewer voices belong in output styles. They are the choice for persistent personas that people can switch between and share across a project.

The naming rules belong in CLAUDE.md, which is the place for project conventions Claude should always follow.

After that move, the team uses the append flag only for one-off additions, such as an output format or some domain context for a single `-p` (non-interactive) script.